**Q: I went digging through the beta namespaces of the Anthropic C# SDK for the Files API types and came up empty. Where are they?**

They are in `Anthropic.Models.Files`, a namespace with no `Beta` segment in its name. In the official C# SDK for the Claude API, you import that namespace for the Files API types and make the calls through `client.Files` on your `AnthropicClient`:

```csharp
using Anthropic;
using Anthropic.Models.Files;
```

For example, `client.Files.Download(fileId)` downloads a file such as the output produced with Agent Skills, and you then call `ReadAsStream()` on the response to read it. The types sit apart from the message types in `Anthropic.Models.Messages`.